While reviewing a colleague's code, Hannah finds a line that labels a request as unencrypted whenever no server name came with it. A test client that connects securely by IP address is being mislabelled.

The code is a decider, the process that approves requests for `srt-proxy` in Anthropic Sandbox Runtime. The `req` frame that describes a request carries `sni`, the TLS server name, only for a request inside a terminated tunnel whose client sent one. Otherwise the field is left out, never sent empty.

A frame without `sni` therefore has two possible origins. It may be a plain-HTTP request, or a TLS request from a client that sent no server name, such as one that connected by IP address. The frame has no scheme field, so only `port` can tell the two apart. A missing `sni` is not proof of plain HTTP.